Librarians at a regional consortium ask an assistant to merge duplicate catalog records, a job of six or seven minutes. The staff tool is Java and the branch portal is PHP. In both, librarians want to keep asking questions while the merge runs.

Async tools on the Claude Messages API allow that with no beta header. The application replies to the merge call at once with a `tool_result` marked as running, and sends the outcome in another `tool_result` for the same call. The wait tool has to be declared in `tools` as well.

In the Java SDK, add this call to `ToolResultBlockParam.builder()`:

```java
.status(ToolResultBlockParam.Status.RUNNING)
```

In the PHP SDK, pass this argument to `ToolResultBlockParam::with(...)`:

```php
status: Status::RUNNING
```

PHP's `Status` here is `Anthropic\Messages\ToolResultBlockParam\Status`. In either language, the block can't carry `is_error` alongside `status`.